**Decision Guide: Choosing a FHIR Response Status**

This guide applies the rules of the fhir-developer skill, which Anthropic ships in the Claude for Healthcare plugin, to the question of what a FHIR R4 endpoint should send back.

**Did the operation succeed?** Match the answer to the endpoint. A create through `POST /[ResourceType]` returns 201 along with a Location header. A delete through `DELETE /[ResourceType]/[id]` returns 204. Reads use `GET /[ResourceType]/[id]` and updates use `PUT /[ResourceType]/[id]`, and both return `200 OK` when successful.

**Is a field missing?** First confirm that it is truly required. An Encounter needs only `status` and `class`. Its `subject` and `period` have cardinality 0..1, which means optional, and the skill warns that enforcing them is a common mistake. If a required field is absent, return `422 Unprocessable Entity`.

**Is an enum value outside its allowed set?** Return 422 here as well. The skill lists 400 as a common wrong answer.

**Did an If-Match header fail to match the ETag, the resource's version tag?** Return `412 Precondition Failed`. This is the second case in which the skill says developers wrongly reach for 400.

**What goes in the error body?** Whatever the error status, the skill calls for an OperationOutcome. It declares `"resourceType": "OperationOutcome"` and reports problems in an `issue` array, where each entry has a `severity`, a `code` and `diagnostics` text. A missing patient looks like this:

```json
{
  "resourceType": "OperationOutcome",
  "issue": [{"severity": "error", "code": "not-found", "diagnostics": "Patient/123 not found"}]
}
```